Sequential agent workflows, which run tasks in a fixed order, are recommended by Anthropic for four situations: multi-stage processes where each step depends on the previous output, data transformation pipelines where each stage adds specific value, tasks that can't be parallelized due to inherent dependencies, and draft-review-polish cycles. Anthropic advises skipping them when a single agent can handle the entire task effectively, when agents need to collaborate rather than hand off work, or when the task doesn't naturally fit sequential steps.